**The `aws-amplify` skill**

`aws-amplify` is a skill included in the AWS Amplify plugin on the Claude marketplace, where it appears under the heading "What's included". The skill's description opens with these words: "AWS Amplify, the default for deploying or hosting any website or web app on AWS." Calling AWS Amplify the default is the skill description's own claim about the service.